**Q: Secrets are done for my copy of Anthropic's Long-Horizon Coding Agent Demo, but I gather there are plain Actions variables too. What goes in there, and how do I control who can approve a build?**

Approval is controlled by `AUTHORIZED_APPROVERS`, a comma-separated list of the GitHub usernames allowed to approve builds. It is one of seven variables that anthropics/riv2025-long-horizon-coding-agent-demo uses.

`AWS_REGION` names the region where the infrastructure is deployed, for example `us-east-1`. `AGENTCORE_AGENT_ID` is the runtime ID from the output of `make create-runtime`. `APP_CDK_STACK_NAME` is the CDK stack name for the app that the agent generates, for example `canopy-app-stack`.

The CDK deploy outputs the last three: `PREVIEWS_BUCKET_NAME` (the S3 bucket for preview deployments), `PREVIEWS_CDN_DOMAIN` (the CloudFront domain for previews) and `PREVIEWS_DISTRIBUTION_ID` (the CloudFront distribution ID, used for cache invalidation).